When a PagerDuty API request is authenticated with an OAuth user token, only one thing changes: the form in which the token is sent. The `Token token=` form is replaced, and the rest of the request stays the same, according to the pagerduty-api skill in Anthropic's claude-tag-plugins repository. The header to send in that case is `Authorization: Bearer <token>`.